When HR runs an investigation and legal only advises, or when counsel did not direct it for the purpose of obtaining legal advice, the privilege analysis changes materially and default privilege labels may mislead. For that reason Claude is instructed to ask whether the investigation is attorney-directed before a matter opens and, if it isn't, to raise the question with the attorney before any log or file exists. The instruction and its reasoning belong to the internal-investigation skill in Anthropic's employment-legal plugin (claude-for-legal repository).